**Remove gateway in Claude Tag's Federated agent access**

**Remove** in a gateway's row of the **Gateways** table, confirmed with **Remove gateway**, makes Claude stop using that gateway at once. The table is on Claude Tag's Federated agent access page. Removal doesn't delete a connection that used the gateway: it stays in its bundle but no longer works. Until the gateway is registered again, Claude reports "request blocked: this credential's audience isn't registered as a gateway for this organization".